**This seems like a bug. Claude Tag quoted a web page in our Slack thread, and then when I asked it to open that same page, the request was blocked. How can it quote something it can't open?**

That behavior is expected, because two different paths are involved. Claude Tag's web search runs on Anthropic's servers, outside the connection, domain and environment layers that govern network requests from its sandbox.

Opening the page is a network request. In an Anthropic-hosted environment it crosses Agent Proxy, the network boundary, which blocks anything that matches no connection rule, domain entry or environment setting. Search doesn't pass through those layers, so Claude Tag can quote a page that it can't open.